**Recommend and Need in the single-agent-loop-kit audit check-in**

The check-in at the end of the audit step in Anthropic's single-agent-loop-kit has parts called Found, Recommend and Need. Under Recommend, Claude gives the order in which it would work the plan in `single-loop/PLAN.md`, along with its reasons. Under Need, it puts one question to the person: "Are these verdicts right?" A verdict is the decision the audit gives each agent, such as `fold` or `keep`.